**When eval scores describe something other than production**

An eval of a Claude application can run cleanly and still report on code that no user ever touches. This happens when the eval script contains its own freshly written Claude call: that copy differs from production behavior without any warning, and the grades reflect the copy. The failure mode is called reimplementing the app. Avoiding it takes one requirement on the eval runner, the script or test suite that sends each input through the app: it has to invoke the real entry point of the application.